**A conversation between two engineers about remembering things with Claude**

*Ravi:* Our C# build assistant forgets the team's preferences every morning. Does the Claude API have something for that?

*Mei:* The memory tool. Claude keeps files under `/memories`, and they are still there in the next session, so what it wrote on Monday is available on Tuesday.

*Ravi:* Where does Anthropic put those files?

*Mei:* You decide that. The tool is client-side, so storage is whatever our implementation makes it. The C# SDK has helpers for building the backend, and so do the Python, TypeScript and Java SDKs.

*Ravi:* How many operations do we have to support?

*Mei:* Six. Claude reads with `view`, starts a file with `create`, updates one with `str_replace` or `insert`, changes its name with `rename`, and removes it with `delete`.

*Ravi:* We have forty developers. Can I deploy the reference implementation as it is?

*Mei:* Not for a shared deployment, because it ships without access control. Our tool handlers need to authenticate the caller, and each developer needs a memory directory of their own.

*Ravi:* It would be handy if the assistant remembered the package registry token too.

*Mei:* That one stays out. Tokens, passwords, API keys and any other secrets must never be stored in memory files.

*Ravi:* And details about people?

*Mei:* The general rule is to be cautious with personally identifiable information, and to check privacy regulations such as GDPR and CCPA before persisting user data.